Suppose Claude made a three-slide deck with the `pptx` Agent Skill and the user now wants a fourth slide. The second Messages API request carries four things in the Anthropic Go SDK: the same skills, the code execution tool again, the earlier turns (the reply converted by `response.ToParam()`) followed by the new message, and the first response's container id. Skills and id travel together in `OfContainers`.

```go
messages := []anthropic.MessageParam{
    anthropic.NewUserMessage(anthropic.NewTextBlock("Create a 3-slide presentation on X")),
    response.ToParam(),
    anthropic.NewUserMessage(anthropic.NewTextBlock("Add a fourth slide")),
}
tools := []anthropic.ToolUnionParam{
    {OfCodeExecutionTool20260521: &anthropic.CodeExecutionTool20260521Param{}},
}
container := anthropic.MessageCreateParamsContainerUnion{
    OfContainers: &anthropic.ContainerParams{Skills: skills},
}
if response.Container.ID != "" {
    container.OfContainers.ID = anthropic.String(response.Container.ID)
}
```